Soil sensors on a vineyard go offline now and then. The irrigation advisor, written in Go, lets Claude read them, and its developer would like an offline sensor reported as a clear sentence instead of a raw network error.

The Go SDK's tool runner (beta) doesn't currently let code intercept tool errors on their way to Claude. An error returned from the handler, the function that implements the tool, is converted internally into a tool result marked `is_error: true`. Custom wording has to come from the handler: catch the error there and return a result with a `nil` error.

```go
reading, err := readSensor(ctx, input.Plot) // the app's own function
if err != nil {
	reading = "Sensor for this plot is offline."
}
return anthropic.BetaToolResultBlockParamContentUnion{
	OfText: &anthropic.BetaTextBlockParam{Text: reading},
}, nil
```

The Go SDK doesn't log failed tools, so the `if err != nil` branch is also where logging goes.